Daniel Lereya, chief product and technology officer at monday.com, described the shift to an agent-first product as "one of the most significant decisions we've made as a company." Quoted in an August 2026 claude.com article, Lereya said it meant fundamentally reimagining what the platform should do, not just adding AI to existing workflows. Lereya also said monday's vision is to be the place where people and AI agents work together seamlessly, and named Anthropic and Claude as trusted partners in bringing that vision to life.